**When can I lock September's numbers? I'm used to the old Usage and Cost API showing usage within half an hour, so I planned to close the books on October 1.**

No date exists after which a month's values are final in the Usage and Cost Analytics API (beta), and values can change later. The delay is also longer than you remember. Analytics data typically refreshes within 4 hours of the underlying usage and can take up to 24 hours. The half-hour figure belongs to the legacy Usage and Cost API, where usage data typically appears within about 30 minutes and cost data is daily. A pull made early on October 1 can therefore lack part of September 30, and even a later pull is subject to change.